Each web search that an agent runs in a Claude Managed Agents (beta) session adds a per-request price to the session's list cost, while a web fetch adds no per-request charge. Fetches are not metered at all. A session with three searches therefore shows `web_search_requests` as `3`, and `web_fetch_requests` stays at `0` even if the agent fetched pages. Both counts are kept for pricing in the `server_tool_use` object of the session's `usage`.